`version` is an optional key in the object form of `agent` on `POST /v1/sessions`, the raw HTTP call that creates a Claude Managed Agents session (beta `managed-agents-2026-04-01`). The object identifies an agent created earlier with `POST /v1/agents`, and either of these shapes can be sent.

Without it:

```json
"agent": { "type": "agent", "id": "agent_abc123" }
```

With it, as a number:

```json
"agent": { "type": "agent", "id": "agent_abc123", "version": 1 }
```

Both shapes keep `type` and `id`.